**Q: Beginner here. Does Claude compose its whole response and then send it, or does length really affect how long my API call runs?**

Length matters directly. Claude generates output as tokens, small pieces of text, and it writes them one after another. A longer response needs more of those sequential steps, so each token Claude doesn't have to write comes off the time to finish.

The count includes more than the visible reply. Thinking tokens, the reasoning Claude may produce besides its answer, are written the same way and add to the wait too. When you want a Claude API call to complete sooner, look at both: an unneeded introduction in the reply and a long stretch of thinking each push the finish later.